`has_more` is a variable in the Python example from the pagination reference of the `fhir-developer` skill, part of Anthropic's Claude for Healthcare plugin. It records whether further FHIR search results exist beyond the current page. The code queries with `limit=_count + 1`, where `_count` is the requested page size, sets `has_more` by comparing the number of results with `_count`, and then trims the list with `results[:_count]`.

```python
# Query with limit + 1 to detect if there are more results
results = db.query_patients(name=name, limit=_count + 1, offset=_offset)
has_more = len(results) > _count
results = results[:_count]  # Trim to requested count
```